Priyanka, chief of staff at a hotel group, asks questions that jump between bookings, staffing, and marketing. The Databricks connector her team added to Claude handles booking questions only. Browsing Claude's connectors directory, she sees an entry called Databricks Genie and assumes it duplicates what she has.

The two are separate. Genie is Databricks's natural language interface that turns plain English questions into SQL. The Genie Agent Server, which an organization owner adds to Claude as a custom connector, provides that translation for one Genie Agent (formerly called a Genie Space). The Databricks Genie connector in the connectors directory connects Claude to a different server, Databricks's Genie One MCP server, which answers questions across the Databricks workspace. For questions that range over the whole workspace, the directory's Databricks Genie connector is the one that fits Priyanka's need.